**`MCP server "<name>" is disabled` in Claude Code**

```text
MCP server "<name>" is disabled — re-enable it via /mcp to use its tools
```

This message appears in a tool result when Claude called a tool on an MCP server that is turned off. Claude Code didn't connect to the server, so the tool didn't run, and Claude received this text in place of a result. If you meant to turn the server off, do nothing. If Claude needs its tools, turn the server back on from `/mcp` at the Claude Code prompt.